A developer at a small travel agency is building an itinerary planner that calls Claude through the company's AWS account. Before the owner approves the project, she asks what the model calls will cost, and the developer has only a rough guess scribbled in a spreadsheet.

The planner reaches Claude on Amazon Bedrock through the `bedrock-runtime` endpoint, the one that serves the `InvokeModel` and `Converse` APIs. Pricing for Claude models on Amazon Bedrock is published by AWS, on the Amazon Bedrock pricing page at https://aws.amazon.com/bedrock/pricing/. That page is where the developer should look up prices for the Claude model the planner uses and replace the guess in the spreadsheet. Two companion references cover the same topic: the Bedrock pricing guide in AWS's documentation, and Anthropic's "Cloud platform pricing" details in the Claude Platform documentation.